**Checklist: type coverage for a Claude Messages API stream parser**

A parser for streamed Messages API responses meets three unions, meaning fields that can hold one of several object types. Use this list to confirm that the parser has a branch for each member.

**1. `content_block` in `content_block_start` (twelve types).** Confirm handling for TextBlock, ThinkingBlock, RedactedThinkingBlock, ToolUseBlock and ServerToolUseBlock. Then confirm the six result blocks: WebSearchToolResultBlock, WebFetchToolResultBlock, CodeExecutionToolResultBlock, BashCodeExecutionToolResultBlock, TextEditorCodeExecutionToolResultBlock and ToolSearchToolResultBlock. ContainerUploadBlock completes the set.

**2. `delta` in `content_block_delta` (five types).** Each type stores its payload under a different field name, which a Python lookup table can capture:

```python
PAYLOAD_FIELD = {
    "text_delta": "text",
    "input_json_delta": "partial_json",
    "citations_delta": "citation",
    "thinking_delta": "thinking",
    "signature_delta": "signature",
}

def payload(delta):
    return delta[PAYLOAD_FIELD[delta["type"]]]
```

Check that `partial_json` is treated as a string rather than as a parsed object.

**3. `citation` in `citations_delta` (five types).** The payload here is an object. It can be a CitationCharLocation, a CitationPageLocation, a CitationContentBlockLocation, a CitationsWebSearchResultLocation or a CitationsSearchResultLocation. The last two names start with the plural "Citations", which is easy to mistype.

**4. Signature handling.** Confirm that the parser doesn't finalize a thinking block early. The API delivers the block's `signature` in a `signature_delta` event immediately before that block's `content_block_stop` event. The value is opaque, and it is used to verify that the block came from Claude when an application passes the block back to the API.